When a user records what one agent in a swarm depends on, the possible answers are the agents defined earlier in the setup plus "No dependencies". The option list is therefore assembled from the user's previous answers. More than one option can be picked, because the AskUserQuestion prompt uses `multiSelect: true`. This is the "Dependencies" question in the Guided task creation mode of the multi-agent-swarm plugin's launch command, a Claude Code slash command that Anthropic's plugin-dev plugin includes as an example in its command-development skill.